**Q: There are some third-party MCP servers I'd like my app to use. I assumed step one is writing my own MCP server so they can talk to it. Right?**

No, the piece you need is an MCP client. In the Model Context Protocol (MCP), connecting to existing third-party MCP servers is the job you build a client for. Writing your own MCP server makes sense when you have a service to distribute to other developers, which is a different goal from the one you describe. A real-world project typically implements one of the two components, so for consuming servers that other people have built, put your effort into the client.